This round's idea for a Claude-powered airline baggage-policy assistant leaves the prompt alone and changes `effort` on the request. The developer knows his runner catches exceptions and retries, so a rejected setting might never show up as an obvious failure.

Eval hill-climbing, which changes an app each round and re-scores it on a fixed eval, calls for a premise probe here. It applies when the change is a config lever rather than prompt content: a model parameter, a tool config, `effort`, or anything else validated server-side at create or call time. He runs one case first, confirms that the setting is accepted, and, where the response exposes it, confirms that it is echoed back. A loud validation error on that one case is the cheap outcome. The expensive one is a runner that degrades the config error into retries or scored zeros and runs the full set anyway.